**Q: How much text can I put into one `anthropic_beta_bedrock_memory` in Terraform? Also, can I create one with nothing in it for now?**

The limit is 100 kB, which is 102,400 bytes. In the Anthropic Terraform provider, a memory is a text document at a path inside a memory store, and its text goes in the `content` argument as UTF-8. The maximum size is stated in bytes rather than in characters.

An empty memory is allowed. Because `content` is a required argument of `anthropic_beta_bedrock_memory`, you can't leave it out, but passing `""` creates a memory with no text:

```terraform
resource "anthropic_beta_bedrock_memory" "example_beta_bedrock_memory" {
  memory_store_id = anthropic_beta_bedrock_memory_store.example_beta_bedrock_memory_store.id
  content         = ""
  path            = "/preferences/formatting.md"
}
```